A game studio's story engine uses Claude Fable 5.1 for plot decisions and another vendor's model for quick bits of banter. Worried that the outside model's lines will spoil Claude's earlier reasoning, the developer plans to restart the conversation after every one.

Restarting is unnecessary. Preserved thinking on the Claude API lets replayed `thinking` blocks be used as long as the conversation before each block is unchanged. Turns from a non-Claude model do not invalidate earlier thinking when three conditions hold. They are appended after the existing history, they are ordinary assistant messages with `text` and `tool_use` content and no `thinking` blocks, and nothing earlier changes.

The engine can therefore convert each banter reply into such an assistant message and add it at the end of `messages`. Thinking that Claude Fable 5.1 produces after that turn also stays valid, so the story can keep alternating between the two models.